**Why review spend differs between repositories**

Spend on Claude's automated GitHub reviews can follow three patterns. It can be one review for each pull request, one review for each push so that cost grows with the push count, or nothing at all until a person comments "@claude review". These patterns match the options "Once after PR creation", "After every push" and "Manual". Together they make up the review trigger setting of Code Review for Claude Code, available on Team and Enterprise plans.